**I build a lot of Remesh studies and reuse pieces of old ones. Which tools does the Claude connector have for creating and editing them?**

The Remesh connector in the Claude marketplace lists nine tools in this area. Three of them create content: `create_conversation`, `create_conversation_messages` and `create_sections`. For reuse, which is your case, there are three duplication tools, one each for conversations, messages and sections: `duplicate_conversation`, `duplicate_message` and `duplicate_section`. Two tools handle removal, `delete_message` and `delete_section`. The last one is `continue_auto_dg_flow`. A conversation, in Remesh's terms, is a structured research session with hundreds of real participants at once, and these tools belong to the design-and-launch side of the connector, which also covers building and refining questions.